Three actions repair one particular result of the Enterprise Frontier Safeguards setup check on Claude Platform on AWS (beta): opening the Data retention page for the workspace (platform.claude.com/data-controls/retention), selecting your bucket in **Safety Case and Transcript storage**, and clicking **Save**. You carry them out in the Claude Console yourself. They are the right response when you select the workspace on the Workspaces page and find that **Cases, transcripts**, listed under **Data retention**, reads **Not copied to your storage** where your bucket should be.